Claude for Nonprofits is Anthropic's offering for nonprofit organizations. Anthropic describes three uses for it: funding a mission, changing how an organization runs, and building new tools or services for the communities a nonprofit serves. The company says the offering was designed in collaboration with nonprofits, so that they can accelerate the work that matters most from day one.